The prompt improver in the Anthropic Console, a tool that uses Claude to refine existing prompts, came with a stated rationale when Anthropic announced it on October 14, 2024. Anthropic argued that the quality of a prompt plays a significant role in how successful a model's responses are for a given task. It added that prompting best practices take time to implement and often vary from one model provider to another.